**Q: My Claude Code hook script writes to `/dev/tty` to print a colored warning. It works when I run it by hand on my Mac but fails as a hook. Bug?**

That is expected behavior. On macOS and Linux, Claude Code runs command hooks in their own session without a controlling terminal. The hook process can't open `/dev/tty` or send escape sequences directly to the Claude Code interface, and launching a helper program won't get around it, because child processes have the same restriction.

Return a field from the hook instead. `systemMessage` shows the user a message, although some events discard it or deliver it elsewhere. `terminalSequence` is the field for triggering a desktop notification, setting a window title, or ringing the bell.